**On macOS, `ant models list` succeeds while my PHP script gets a 401 from the Claude API. Same user, same shell. Should I log in again?**

Check the folders first, since the SDK may be looking somewhere else. On Linux and macOS with `XDG_CONFIG_HOME` set, Anthropic's `ant` CLI keeps its login in `$XDG_CONFIG_HOME/anthropic`, but the Python, Java, Ruby and PHP SDKs read `~/.config/anthropic/`. The SDK then finds no login or an older one, which shows up as a 401 or a credential error. On Windows, the PHP SDK before 1.11.0 also reads a different folder from `ant`.

The fix is to point the SDK at the folder that `ant` reports:

```sh
ant auth status   # note the "Config dir" value
export ANTHROPIC_CONFIG_DIR="<Config dir value>"
```

Run the script again from that shell.